A documentation assistant relies on a shared notes file that anyone in a volunteer community can edit. The file just changed mid-conversation, and the developer wants Claude to see the new version without pasting it in as if the user had written it.

On the Claude API, text that the user wouldn't expect Claude to trust should arrive only in a `tool_result` block, which carries tool output. There are two ways to arrange that whenever the file loads or changes.

The first is to tell Claude to read the file with a tool, leaving the file's text out of that request to read it. The second is for the application to write the tool call itself. After the next user message, it appends an `assistant` message containing a `tool_use` block, then a `user` message whose `tool_result` block holds the file's text.